Writing a transcript, removing one and probing the setup are separate jobs in a customer-held S3 bucket under Claude Platform's Enterprise Frontier Safeguards (EFS), even though one IAM role, the transcripts role, serves all three. Conditions on `aws:SourceIdentity`, the label a role session carries, keep the S3 grants apart. Probe writes, listings and deletions limited to `transcripts/test-setup/` belong to `anthropic-efs-transcripts-check`. Version listing (`s3:ListBucketVersions`) and permanent deletion (`s3:DeleteObjectVersion`) across `transcripts/` need `anthropic-efs-transcripts-removal`. Ordinary writes to `transcripts/` come from sessions labeled `anthropic-efs-transcripts`.